Paused content and a resumption token travel together when certain incomplete Claude batch turns are continued, and they are submitted in a subsequent batch through the Message Batches API. The token can expire soon after the original batch ends, so it pays to check results for a pause quickly. This procedure applies to `pause_turn` results from requests that enabled Resumable Messages, which is in beta.